**Q: Checking my math for the Zoom Video SDK audio sender: 20 ms per call, so 640 samples and 1280 bytes?**

That matches. The Zoom plugin's "Send Raw Audio" example for Windows (anthropics/knowledge-work-plugins) says to pass audio to `IZoomVideoSDKAudioSender::send()`, the method a virtual microphone uses to deliver PCM, in 20 ms chunks. At 32000 Hz mono, one chunk is 640 samples, and with 16-bit samples that comes to 1280 bytes.

The example's send loop defines the sizes this way:

```cpp
// Send 20ms chunks (640 samples at 32000 Hz)
const int SAMPLES_PER_CHUNK = 640;
const int BYTES_PER_CHUNK = SAMPLES_PER_CHUNK * sizeof(short);
```

It then passes `BYTES_PER_CHUNK` as the `length` argument of `send()`, since that parameter is measured in bytes.